**400 responses and spend limits on the Claude API**

A 400 from the Claude API doesn't always point to a faulty request. The API also sends that status when usage reaches a spend limit that you set on an organization or on a workspace. One case differs: a limit on the Claude Code workspace can return a 429 in place of the 400.